`VideoSdkClient` is the Rivet module used in the Video SDK API operations and recording workflow, one of the scenarios in the rivet-sdk skill of the partner-built Zoom plugin (anthropics/knowledge-work-plugins). Its authentication method is Video SDK JWT (JSON Web Token). The skill lists the wrong credential type as a risk for this workflow, meaning confusion between an OAuth client and the Video SDK key/secret.